**After the changelog file is edited, does the generate-changelog command in the Python Agent SDK repo leave it uncommitted for a maintainer to handle?**

It doesn't; committing is part of the instructions. The final step of the `generate-changelog` command in the anthropics/claude-agent-sdk-python repository, defined in `.claude/commands/generate-changelog.md`, tells Claude to commit the changes once CHANGELOG.md has been updated. The command also specifies the wording of the commit message:

```
docs: update changelog for v{new_version}
```

Here `{new_version}` stands for the version being released, and it follows a literal `v`. The command's `allowed-tools` frontmatter line supports this step, since it lists `Bash(git add:*)` and `Bash(git commit:*)` alongside `Edit`.